Anthropic's deployment guide for financial services, introduced on May 5, 2026, sorts its Claude use cases by sector. The groupings are investment banking and private equity, wealth and asset management, and retail and commercial banking. This sector-based set of use cases is one part of the guide, along with a product matrix, agent templates, customer stories, and an adoption playbook.